**`office_metrics`**

`office_metrics` is the part of a Get Connector Usage row (`GET /v1/organizations/analytics/connectors` in the Claude API) that reports a connector's Office Agent activity. It has four keys, one per Office product: `excel`, `outlook`, `powerpoint` and `word`. Each key holds `distinct_session_connector_used_count`, the number of distinct Office Agent sessions that used the connector. Date-range requests return an approximate value with typical error under 2%, and aggregated rows return null where a distinct count cannot be computed. Access requires a Claude Enterprise plan and an API key with the `read:analytics` scope.